**How to run a Claude Code session from start to break**

These steps follow the recommendations in Lydia Hallie's August 14, 2026 article on getting value from Claude Code sessions.

1. **Check your settings first.** In a fresh session, run `/model` and `/effort` once. Each remembers your previous choice and carries it into the next session as the default, so confirm that the selection is deliberate. Settle both before you start, because switching either one mid-conversation can break the prompt cache (the stored state that lets the server skip reprocessing the start of a request) and raise token cost.

2. **See what is loaded.** Run `/context` once while the session is new. It shows items such as `CLAUDE.md` and MCP tool definitions, and you can remove whatever is unnecessary.

3. **Attach files with an @-mention.** An @-mentioned file comes attached to your message. Claude is spared a Read call, and also a search if it would otherwise have had to locate the file.

4. **Keep noisy commands quiet.** Command output joins the conversation the way a file does and remains for the rest of the session. Add quiet flags, or run the command in a subagent.

5. **Clear between tasks.** Run `/clear` when one task ends, so that earlier context with no bearing on the next task is not sent back to the model. This can reduce token usage.

6. **Compact before you leave.** Run `/compact`, which replaces the conversation with a summary, before stepping away from the keyboard. The cache expires after an hour on a subscription, and writing the summary is much cheaper while the conversation is still cached.